**Schema transformation in Claude SDK helpers**

Schema transformation is the step that most Claude SDK helpers apply when a structured outputs schema uses unsupported features. It makes four edits. Unsupported constraints, for example `minimum`, `maximum`, `minLength` and `maxLength`, are removed. Each removed constraint is written into the description of its field. Every object gets `additionalProperties: false`. String formats are filtered down to the supported list only. The Java SDK is an exception, since it leaves schemas untransformed.